A business school student writing about slow product launches asks what can hold an item back before it goes on sale. Lotte Homeshopping, a Korean home shopping operator profiled in an Anthropic case study, had this problem before it adopted Claude. Its launches suffered significant delays because of communication bottlenecks between its quality assurance (QA) teams and its product partners. Before any product could go live, partners needed to verify test reports, documentation and regulatory compliance markings, and that meant a time-consuming back-and-forth through multiple channels. Oh Ju-young of Lotte Homeshopping put it this way: "The communication between our QA team and partners was delaying our launch timeline."